The runner returned by `client.beta.sessions.events.toolRunner` in the TypeScript SDK is an async iterable of tool calls for a Claude Managed Agents session. Consume it with `for await`; each `call` exposes `name` and `isError`, which is enough to log failures. Calling `runner.abort()` stops it. Below, `runTests` is a custom tool defined with `betaZodTool`.

```typescript
const runner = client.beta.sessions.events.toolRunner(session.id, { tools: [runTests], maxIdleMs: 0 });
async function runTools() {
  for await (const call of runner) if (call.isError) console.error(`${call.name} failed`);
}
// elsewhere, to stop it:
runner.abort();
```